The owner of a coffee-equipment shop asks her store's assistant how her grinders performed. She wonders how it could answer well when her question never listed product names or spelled out which data to check.

Andrew McNamara, Vice-President & Head of Machine Learning at Shopify, described how Sidekick, Shopify's Claude-powered assistant, works through such questions. In Anthropic's case study he said merchants "just ask Sidekick and it can combine other aspects of Shopify—look up certain products, write analytics queries, then use that information to write an even better or more contextual analytics query." The case study calls this an agentic loop, meaning the assistant keeps pulling in relevant context as it goes. For the grinder question, Sidekick can look up the products, write a first query, and use what it learns to write a better one.